**Where an MCP interest group's charter file goes**

A charter file under `docs/community/interest-groups/` belongs to an interest group of the Model Context Protocol (MCP) project. It gets there after sponsorship has been secured, through the same charter submission process that working groups follow. The people responsible for submitting it, and for organizing the newly sponsored group, are the group's leaders, who are called Facilitators.